Back from a two-week field trip, a geology lecturer named Ruth faces several hundred messages on her Mac. Some need filing, some can wait until Monday, and many can go. She wants to sort them by talking to Claude.

The Airmail plugin in the Claude marketplace connects Claude to the Airmail email client for macOS through Airmail's MCP server, and its listing includes these tools for handling messages:

```
mark_messages
archive_messages
trash_messages
move_messages
copy_messages
snooze_messages
delete_messages
add_to_list
empty_folder
refresh_inbox
```

Going by the names, Ruth's filing matches `move_messages`, `copy_messages` and `archive_messages`, and her "wait until Monday" pile matches `snooze_messages`. Removal appears under three separate names: `trash_messages`, `delete_messages` and `empty_folder`. The set is rounded out by `mark_messages`, `add_to_list` and `refresh_inbox`. Organizing email is one of the capabilities that the Airmail listing states for Claude.